`app_deauthorized` is the Zoom webhook event that the SaaS OAuth guide in the partner-built Zoom plugin, part of Anthropic's knowledge-work-plugins repository, listens for to handle a user revoking access. When the event arrives at the webhook endpoint, the app reads `payload.user_id` and deletes that user's stored Zoom tokens. For webhook setup, the guide points to the plugin's `webhooks` skill.

```javascript
app.post('/webhooks/zoom', (req, res) => {
  if (req.body.event === 'app_deauthorized') {
    const userId = req.body.payload.user_id;
    await deleteUserZoomTokens(userId);
  }
});
```